**`tool_choice`: the field to change when a replay must call no tools**

`tool_choice` set to `none` prevents tool calls when captured Claude API Messages requests are resent to test preserved thinking. On models with that feature, such as Claude Fable 5.1 and Claude Opus 5.5, each `thinking` block's signature records the `system` prompt, the tool set and the earlier messages, and the API requires them to match on replay. Because `tool_choice` is outside that compared prefix, changing it is harmless. The `tools` array has to stay as captured, since removing a single tool turns every request into a `tool_set_changed` break.